**Deployment options in the Zoom plugin's webhook server example**

The webhook server example in the partner-built Zoom plugin, an Express.js app that receives Zoom webhook events, lists four ways to deploy it. Heroku deployment uses one command:

```bash
git push heroku main
```

On AWS, the setup is a Lambda function behind API Gateway. Vercel and Netlify are listed together as hosts for serverless functions. The fourth option is self-hosting, which combines Nginx, Node.js and Let's Encrypt.